An engineer at a tutoring company builds a weekly report of everyone who belongs to the company's Anthropic organization. He asked for ten people as a quick test, and the script printed all forty-three.

That output is expected from the Admin API, the part of Claude Platform that manages the organization. In the Python SDK (releases from August 26, 2026 on), the member list is an iterator that fetches further pages automatically, so `limit` sets the page size and does not cap the total:

```python
for user in client.beta.organization.users.list(limit=10):
    print(f"{user.id}: {user.email} ({user.role})")
```

Each user carries an `id`, an `email` and a `role`, which is enough for his report. He needs no paging code to reach every member, and to see only ten he can break out of the loop himself. The default `client` reads an Admin API key from `ANTHROPIC_API_KEY`.